**Where to read and change a Google Cloud project's data controls for Claude**

Reading a Google Cloud project's data controls and changing them are done at a single URL path in the Claude API. To read, send GET; to update, send POST. The path, with `{project_number}` as its one path placeholder, is:

```
/v1/organizations/providers/google/projects/{project_number}/data_controls
```

These two operations are the beta Data Controls endpoints for Google-managed projects, named Get Google-Managed Project Data Controls and Update Google-Managed Project Data Controls.